**Q: Does anyone in the MCP community work on file-style access, like reading part of a resource or browsing a tree of them?**

Yes, the File Uploads Working Group does. The Model Context Protocol (MCP) roadmap last updated on 2026-11-16 says this group continues its work on scoped file operations and on filesystem-like resource semantics. It names two such semantics, which match what you describe: range reads and hierarchical listing. The roadmap mentions this effort under the "Improved Primitives" priority area, in addition to the deliverables of the Core Primitives Working Group. It is ongoing work on a roadmap that reflects current thinking rather than firm commitments, so its priority and form may change.